**Q: If a user clicks away in the middle of a Zoom Probe SDK test, can I just let the page change end it?**

The recommendation is against that. The Probe SDK preflight runbook in the partner-built Zoom plugin, in Anthropic's knowledge-work-plugins repository, puts it as a rule: "Always stop active diagnostics before page unload/navigation." It applies both when the page unloads and when the user navigates elsewhere.

In the runbook's lifecycle order, the exit step is `stopToDiagnose*` together with `cleanup()`. The runbook also advises persisting a snapshot of the final report before cleanup, so save that snapshot before `cleanup()` runs.